**Get Messages Usage Report (Claude API)**

Get Messages Usage Report is one of the beta Organization endpoints of the Claude API. A call to it returns a report of how much the organization has used the Messages API, with the usage aggregated into time buckets, meaning spans of time over which usage is grouped. Anthropic's API reference labels this endpoint `[Legacy]`.

```
GET /v1/organizations/usage_report/messages
```